**How to load instructions from a shared directory in Claude Code**

Suppose your team keeps common conventions in `../shared-config`, beside your project, and you want Claude Code to follow them.

**Step 1: Give Claude access to the directory.** The `--add-dir` flag opens directories outside the main working directory to Claude. Access alone does not bring in instructions: by default, CLAUDE.md files from added directories are not loaded.

**Step 2: Turn on memory loading.** Set the `CLAUDE_CODE_ADDITIONAL_DIRECTORIES_CLAUDE_MD` environment variable when you launch:

```bash
CLAUDE_CODE_ADDITIONAL_DIRECTORIES_CLAUDE_MD=1 claude --add-dir ../shared-config
```

Written inline like this, the variable applies to that single launch in Bash or Zsh.

**Step 3: Make it permanent, if you want it every time.** Add the variable to the `env` block in `~/.claude/settings.json`, and it stays on for every session.

**Step 4: Put the shared instructions in files that load.** With the variable set, Claude Code reads these from the added directory:

- `CLAUDE.md`
- `.claude/CLAUDE.md`
- `CLAUDE.local.md`, the file for personal notes
- `.claude/rules/*.md`, the topic-by-topic rule files

Two exceptions apply. A rule in the added directory that sets a `paths` field, the frontmatter that scopes a rule to matching files, is not loaded. The added directory's `CLAUDE.local.md` is skipped when you exclude `local` from `--setting-sources`. If a shared convention has to reach the session, write it in `CLAUDE.md` or in a rule without `paths`.